The Unwrap plugin in the Claude marketplace, which searches and analyzes customer feedback, lists 24 tools on its page. Five of them are `get_started`, `list_views`, `list_feedback_integrations`, `plot_chart` and `leave_feedback`. The listing shows each tool by its name only, under the heading "Tools", and the first entry there is `list_views`.